Someone enhancing an MCP integration with a skill and someone building a standalone skill that works with Claude's built-in capabilities can use the same Anthropic guidance. Skills let either builder teach Claude a workflow once and have it applied consistently. The MCP builder can also turn to a dedicated section on MCP + Skills. Anthropic published this guidance on January 29, 2026 as "A complete guide to building skills for Claude."